Sending `claude-opus-5-6` in `model` matches a Claude Opus 5.6 deployment in Microsoft Foundry that kept its default name, because the default is the model ID. If someone gave the deployment a custom name in the Foundry portal, the request has to carry that name. C# and Go code spells the parameter `Model`. Whichever case applies, the value Foundry expects there is the deployment name.